The shipping firm where Mei works issues all its certificates in-house, and she has been asked to prepare one for the connection between Claude and the firm's internal tool servers.

MCP Tunnels (private beta) accepts a CA certificate from an organization's own PKI, uploaded with `POST /v1/tunnels/{id}/certificates` on the Tunnels API. The certificate must meet these requirements:

- It is a single PEM-encoded certificate of at most 8 KB.
- It is within its validity period.
- BasicConstraints has `CA:TRUE` and is marked critical.
- A SubjectKeyIdentifier extension is present.
- KeyUsage includes `keyCertSign`.
- The key is RSA 2048-bit or larger, or ECDSA P-256 or larger, with a SHA-256 or stronger signature.

Because only a single certificate is allowed, Mei uploads one CA rather than a bundle. Organizations using the setup binary get a compliant CA automatically.